Halfway through a long migration, a database administrator decides he wants a warning before any forced folder deletion. He hesitates, because he assumes a new safeguard means quitting Claude Code and starting over, and he doesn't want to interrupt the session.

With the hookify plugin from Anthropic's claude-plugins-official repository, no restart is needed. A new rule takes effect on the very next tool use. He creates it:

```bash
/hookify Warn me when I use rm -rf commands
```

Then he tests it right away by asking Claude to run a command that should trigger it:

```
Run rm -rf /tmp/test
```

The hookify README says the warning message should appear immediately. Turning rules on and off works without restarting too: he can set `enabled: false` or `enabled: true` in the rule's `.local.md` file, or use `/hookify:configure`.